How long has each session on a Claude Code self-hosted runner been sitting idle? The runner's Prometheus metrics report this per session: a reading of `0` marks a busy session, and any other reading is the number of seconds since it became idle. The metric to read is `claude_code_self_hosted_runner_session_idle_seconds`. If it has no series on a runner, that runner holds no session, and if the metrics don't respond, the runner process might have exited. Self-hosted environments run cloud sessions inside your network and are in public beta on Team and Enterprise plans.